A harbor authority's data server hosts tide tables and berth administration side by side. The developer wants Claude's token sent with tide-table requests only, and had been planning a small proxy to strip it from everything else.

A Bundle credential in the Claude Tag API handles that without a proxy. The API is in beta, for Claude Enterprise organizations only. Two fields decide where the credential goes. `allowed_hosts`, a required list of strings, names the hosts that get it, here the data server. `path_prefixes`, an optional list of strings, names the paths that get it, so the developer lists only the tide-table prefix there. Omitting `path_prefixes` has the opposite effect: its default is every path, which on this server includes the berth administration pages.